An onboarding checklist for a climbing gym's membership portal has a blank line labeled "add Claude to the project." The portal is written in PHP and manages its packages with Composer.

One command fills the blank. It installs the Anthropic PHP SDK, which exposes Claude Managed Agents through calls such as `$client->beta->agents->create` and `$client->beta->sessions->create`, and it adds the Guzzle package alongside:

```bash
composer require "anthropic-ai/sdk" "guzzlehttp/guzzle"
```

The two package names are `anthropic-ai/sdk` and `guzzlehttp/guzzle`. Afterwards the developer should check which SDK version was installed, because Anthropic's PHP examples for Managed Agents need 1.0.0 or later; earlier versions require a `type:` argument on most `::with()` calls. With the packages in place, the portal's code can construct a client that reads its credentials from the environment:

```php
use Anthropic\Client;

$client = new Client();
```